**I installed a little third-party utility that displays my Claude usage, and lately Claude Code keeps saying `Login expired`. Could those be related?**

They could be. With repeated `Login expired` messages, check what else uses your saved login. Any program other than Claude Code that can use it is a candidate, and a tool that shows your usage is a typical example.

You can test it directly. Quit the utility, then run `/login` in Claude Code to re-authenticate, and watch whether the logouts continue. If they stop, keep that program from starting again.

If the logouts continue, check the other possibilities: a saved login that was copied to another machine, or an inaccurate system clock, which matters because token validation depends on correct timestamps.